Family historians use a research agent that searches parish-record websites with `claude-sonnet-5-6`. Its author wants browser actions to begin before Claude finishes each reply, and asks which switches to flip.

The feature is early start on the SDK tool runner, for the browser and computer toolsets (beta, Python and TypeScript). It takes two settings together, both passed to the tool runner:

| SDK | Settings |
| --- | --- |
| Python | `stream=True`, `run_tools_eagerly=True` |
| TypeScript | `stream: true`, `runToolsEagerly: true` |

The loop body needs a change as well. With `stream` on, every pass over the runner hands back a stream instead of a message, so code written for finished messages has to be adapted.

One warning comes with it. A call started this way is irreversible: the action goes through even when the response is later cut off or the loop exits, and Claude doesn't get to read the result.